Suppose a user's most recent text chat in a Claude app ran on Opus. When that user begins a spoken conversation, it opens on Opus as well, moved automatically to the latest Opus generation. Sonnet and Haiku are carried over in the same way. This is how voice mode (beta) sets its initial model, within what the user's plan allows and excluding Claude Fable, which it does not currently support.